The latest target date among the active work items of the Model Context Protocol (MCP) Governance Working Group is 2027-05-31, and two items share it. One is a posting cadence together with a first published post, under the name "State of MCP Community". The other is a page titled "Ways to contribute beyond code". Neither has a named champion in the charter, and neither is shown as having moved beyond Planning.